**Status code lookup for user profile work on Claude Platform**

The same HTTP status means different things depending on which request produced it. This table covers requests involving a user profile, the `uprof_` record that identifies one end customer.

| Request | Response | Meaning and next step |
| --- | --- | --- |
| `DELETE /v1/user_profiles/{id}` | `400` | The profile may still be attached to a workspace. Archive every workspace that has it attached, then delete. |
| The same delete, after archiving | `400` | Follow the error message, which can name a time to wait before retrying. The request must go through a workspace that isn't archived. |
| Delete | Server error | Retry it. |
| Retried delete | `404` | The first delete went through. |
| Any user profile endpoint, deleted ID | `404` | Expected after a delete. |
| Inference request carrying a deleted ID | Success | Possible for up to about 10 minutes after the delete. |
| Inference request carrying a deleted ID, later | `400` | Platforms that check the ID on every request now reject it. |
| List with the `enforcement_status[]` filter | `400` | Check whether `anthropic-beta` holds `user-profiles-2026-09-04` or an earlier user profiles beta. |

Three rows need extra care. Archiving a workspace to clear the first `400` can't be reversed: it halts all requests through that workspace and cuts off its files and batch results. A success with a deleted ID is no reason to keep using it, and applications should stop sending that ID on every platform. The old beta behind the list error also strips `enforcement_status` and `enforcement_actions`, the fields that report restrictions and bans, from responses. Remove that one beta and leave the others in the header.